**Q: A colleague told me the Monta plugin for Claude has a command that hands a faulty charger's recent bad sessions to Monta AI for an explanation. True?**

True, and the command is `/diagnose`. It asks Monta AI why a charge point is failing, working from that charge point's recent failed charges and its recent zero-energy charges, the ones in which no energy was delivered. `/diagnose` is one of six commands in the Monta plugin, which lets Claude operate EV charging infrastructure through the Monta API. For the charge point's status, connectors, recent charges, statistics and logs, the plugin has a different command, `/charge-point`.